**Can Anthropic's PDF Viewer plugin fill in forms?**

It can, through the `/pdf-viewer:fill-form` command. That command belongs to the PDF Viewer plugin in the anthropics/knowledge-work-plugins repository on GitHub, and it fills a PDF's form fields interactively. Completion is guided and goes field by field, with a live preview in the plugin's viewer, so you get visual feedback on the form as it is filled in. Once the form is done, you can download the resulting PDF from the viewer toolbar.